500KB-2MB and roughly 5,000-15,000 lines are the ranges used to judge whether a 12-section clinical trial protocol came out at a reasonable length after its section files were joined. The first range is the typical file size, and the second is the appropriate line count. They come from the Step 5 quality checks of the clinical-trial-protocol skill in anthropics/healthcare and apply to the combined file `protocol_complete.md`.